`implementation("com.anthropic:anthropic-java:3.27.0")` is the Gradle line that adds the Anthropic Java SDK to a project that calls the Claude API. It sits in the `dependencies` block, and `mavenCentral()` is the repository it comes from:

```kotlin
repositories {
    mavenCentral()
}

dependencies {
    implementation("com.anthropic:anthropic-java:3.27.0")
}
```

Maven projects express the same three values as groupId `com.anthropic`, artifactId `anthropic-java` and version `3.27.0`. The number 3.27.0 is what the Claude API quickstart shows; look on Maven Central for the SDK's current version.